`change.md` is the written rationale for a non-baseline variant in a Claude app eval built with the claude-api skill. A non-baseline variant is a modified version of the app kept in a directory like `v1` or `v2`. The file states what was changed and why, and the report presents that reasoning in its Harness Changes panel. With it, someone reading the report can tie a metric that moved to the edit behind it. If it is absent, the panel has no rationale, and the report builder gives no error.